Connectors, skills and plugins are the three building blocks through which Claude becomes specific to a financial services firm, according to Anthropic's guide "Claude for the financial industry." Connectors give Claude access to the firm's data. Skills teach it how to complete specific tasks in a repeatable way. Plugins bundle skills, subagents and connectors into installable packages for a specific job.